Multiagent layering is how Claude Managed Agents combines web domain filters when a coordinator agent calls agents from its roster. A roster agent's thread is bound at once by its own lists, those of every agent that called it, and the coordinator's current lists. `allowed_domains` intersect and `blocked_domains` union, so access can narrow but never widen. When allow-lists are disjoint, the tool remains available yet every call fails `url_not_allowed`, and the tool description tells the model so. Keep a roster allow-list inside the coordinator's.